**Linux, Claude Desktop on 3P. Does `egressProxyUrl` cover app updates?**

It doesn't. On Linux, the app update check and download follow your package manager's own proxy configuration. A proxy pinned in `/etc/claude-desktop/managed-settings.json` applies to other traffic, such as the app window and in-app sign-in (Claude Desktop 1.44121.1 or later):

```json
{
  "egressProxyUrl": "http://proxy.example.com:8080"
}
```

To send updates through a proxy, configure it in the package manager. macOS and Windows handle updates differently: there the app contacts the update hosts through its own proxy, and the platform's updater follows the OS proxy settings.